# Cheat sheet: which technique changes a credential in the Anthropic C# SDK v13?

A v13 client for the Claude API holds exactly one of `ApiKey`, `AuthToken` or `ClientOptions.Credentials`. The way to change it depends on what you have in hand.

**You have a `ClientOptions` object that you built yourself.** Set the old credential to `null`, then set the new one. A `null` property doesn't count as a credential. The Java SDK v3 builders apply a matching rule to `apiKey`, `authToken` and `configurationProvider`, where an empty `Optional` is also disregarded.

**You have an `AnthropicClient` and want a copy with another credential.** Call `WithOptions`, which takes a modifier for the options, and set the credential in that modifier. It replaces the original whichever kind that was, so `ApiKey = null` can be dropped from beside `AuthToken = token`. In the Go SDK v2, a credential option on a request works comparably for that request, without `option.WithHeaderDel("X-Api-Key")`.

**You want a copy with the same credential.** Set none in the modifier. The copy retains the credential, `BaseUrl` and `ExtraHeaders` of the original, and this holds even when the modifier returns new `ClientOptions`.

**You have a cloud platform client.** The Bedrock, Bedrock Mantle, Foundry, Google Cloud and AWS clients and `AnthropicVertexClient` keep the credentials they were built with, and most authenticate through the `Authorization` header. In their releases that depend on v13, an `ApiKey` or `AuthToken` set through `WithOptions` is ignored. For `AnthropicAwsClient`, build a new client and put `ApiKey` in `AwsClientOptions`.